`Concurrent subagent limit reached` is the message Claude Code shows when a session hits its cap on subagents running at the same time. The condition is temporary: Claude can start more subagents after the running ones finish. From v2.1.349 the default cap is 64 on a machine with more than 4 GB of memory and 32 on one with 4 GB or less, and `CLAUDE_CODE_MAX_CONCURRENT_SUBAGENTS` changes it.